Verification on agentic coding tasks, meaning a check of a change before it's reported as done, is something Claude Sonnet 5.5 generally does. At `low` effort it sometimes reports completion without a check that exercises the change, for example skipping the tests because the project's dependencies aren't installed. If transcripts show finished changes with no test or build output, add a system prompt paragraph that requires a real check. At `low` effort this makes skipped or superficial checks rare, with no measurable change in task quality and a slightly higher cost per task.